**How to start a federal watch at the Federal Register**

The source catalog for the reg-feed-watcher skill, part of the regulatory-legal plugin in Anthropic's claude-for-legal repository, tells users to begin with the Federal Register API because most federal agency documents pass through it. These steps follow its guidance, with URLs verified as of May 2026.

1. Query the endpoint. It needs no key and returns JSON for all federal rules, proposed rules, notices and presidential documents, including the abstract, effective date, comment deadline and citation.

```
https://www.federalregister.gov/api/v1/documents.json
```

2. Narrow the results with filters for agency, earliest publication date and document type. The type filter accepts RULE, PRORULE, NOTICE or PRESDOCU. Full documentation is at federalregister.gov/developers/documentation/api/v1.

```
conditions[agencies][]=<slug>
conditions[publication_date][gte]=<YYYY-MM-DD>
conditions[type][]=RULE
```

3. Add agency feeds for their own announcements. SEC press releases arrive as open RSS at `https://www.sec.gov/news/pressreleases.rss`, with other SEC feeds gathered at sec.gov/about/rss-feeds. The SEC's EDGAR structured-filing feeds at sec.gov/structureddata/rss-feeds refresh every 10 minutes during business hours. For the CFPB, the Newsroom page at consumerfinance.gov/about-us/newsroom/ carries rules, enforcement, circulars and the blog and offers an RSS subscription, while `consumerfinance.gov/activity-log/` is the broadest single CFPB URL.

4. Expect overlap. News of adopted SEC rules typically posts to the Federal Register too, and the catalog says to deduplicate those items. Major CFPB rules likewise appear in the Federal Register as well as on the bureau's own pages.